A one-person shop selling a browser extension that explains news articles has little appetite for maintaining retry code. Its owner would rather state in the original request that another attempt should follow if Claude declines.

Server-side fallback on the Claude API fits that wish, and the request field for it is `fallbacks`. The field comes with its own rules, and those rules include how the settings of each attempt resolve. That matters for the extension, because its requests carry settings that the owner chose deliberately, and she needs to know which settings a later attempt ends up with. She reads the rules in the Server-side fallback requests reference, adds `fallbacks` to the request accordingly, and checks how the settings resolve for each attempt.